**Where Zoom Meeting SDK local recordings are saved on Windows**

By default, a local recording made through the Zoom Meeting SDK on Windows lands under `%USERPROFILE%\Documents\Zoom\`, which is the user's Zoom recordings folder. Inside it sits a meeting subfolder named in the pattern `Meeting ID - Date/`. This layout is described in the local-recording guide of the Zoom plugin in Anthropic's knowledge-work-plugins repository. An app that needs the exact path receives it in the callback for finished MP4 conversion, `onRecording2MP4Done()`.